An operations manager is uneasy about letting an assistant change her team's app-tracking setup. She asks whether changes get shown and approved before they happen, and whether that rule holds across all of a plugin's workflows.

In the AppFollow AI Toolkit plugin from the Claude marketplace, the `using-appfollow` skill covers this. The listing calls it an always-loaded discipline for every AppFollow toolkit skill, to be read before calling any AppFollow MCP tool, meaning any tool reached through the plugin's Model Context Protocol connection. It enforces the preview→approval→confirm write ritual: a write is first previewed, then approved, then confirmed. It also enforces a shared MCP error-code vocabulary, a common set of error codes for the toolkit's skills. Because `using-appfollow` applies to every skill in the toolkit, the manager's question has the same answer for each workflow.